**Branches and new conversations under preserved thinking**

Preserved thinking binds each Claude API thinking block to the `system` prompt, `tools` and messages that produced it, on models such as Claude Fable 5.1 and Claude Sonnet 5.5. Reasoning therefore cannot be carried into a new conversation. A branch that replays the history unchanged up to the fork keeps its thinking. Any other new conversation starts from a summary of the earlier work, without the old thinking blocks.